**Writing a Windows path for Claude for Desktop's MCP configuration**

A Windows path with single backslashes needs adjusting before it goes into Claude for Desktop's JSON configuration for a compiled Go server that speaks the Model Context Protocol (MCP). Either double each separator as `\\` or switch the separators to `/`. Add `.exe` to the binary's name as well, so that `weather` becomes `weather.exe`. The finished absolute path is the value of `command` in `claude_desktop_config.json`.

```json
"command": "C:\\ABSOLUTE\\PATH\\TO\\PARENT\\FOLDER\\weather\\weather.exe"
```